**Q: If the Claude Tag gateway sample logs `unmapped_subject` instead of `organization_not_in_config`, that proves the agent is one of ours and I can paste it into `principals`. Yes?**

No. In anthropics/claude-tag-wif-gateway-sample, pin a logged subject only if it starts with your organization's Subject prefix, whatever reason was logged. The reason only compares the subject with your config, so it does not replace that check. The log can also show agents of other organizations. Your prefix appears in the **Connect a gateway** dialog of Claude Tag admin settings and has this form:

```
wimse://identity.anthropic.com/org/<YOUR_ORG_ID>/agent/
```

Compare the subject with that prefix before adding it to `config.yaml`.